**Troubleshooting: List project attachments in the Claude Compliance API**

These entries concern results from `GET /v1/compliance/apps/projects/{project_id}/attachments`, which returns `ProjectFile` objects (binary files) and `ProjectDoc` objects (plain text documents).

**A file ID that worked earlier is now not found.**
Check whether the project's `is_coordinated` value is true. In such a project, file IDs start with `claude_proj_file_`, and every save of a file assigns it a new `id` and a new `created_at`. The old `id` is not found after that. List the attachments again to get the current ID. In any project, treat a `ProjectFile` ID as opaque.

**A filename looks like a path.**
This is expected when `is_coordinated` is true. There, the `filename` of a `ProjectFile` is its path from the project's root. Elsewhere it is a display name such as `document.pdf`.

**`updated_at` is null on every project document.**
Nothing is wrong with the request. The field is reserved for future use and is currently always null. The other `ProjectDoc` fields are `type` (`"project_doc"`), `id` (for example `claude_proj_doc_abcd`), `created_at`, `filename` (for example `document.txt`) and `mime_type`, which is fixed at `text/plain`.

**It is unclear where to fetch an attachment's content.**
Files and documents use separate endpoints. Download the raw bytes of a file with `GET /v1/compliance/apps/chats/files/{claude_file_id}/content`. Read the text of a project document with `GET /v1/compliance/apps/projects/documents/{claude_proj_doc_id}`.